**I'm new to tracing and haven't picked an observability platform. Can I just look at what the Anthropic Python SDK emits?**

Yes, print the spans to your console. Register an OpenTelemetry tracer provider, the object that creates spans and passes them to an exporter, and give it a `ConsoleSpanExporter`. Then make an ordinary call:

```python
from anthropic import Anthropic
from opentelemetry import trace
from opentelemetry.sdk.trace import TracerProvider
from opentelemetry.sdk.trace.export import ConsoleSpanExporter, SimpleSpanProcessor

provider = TracerProvider()
provider.add_span_processor(SimpleSpanProcessor(ConsoleSpanExporter()))
trace.set_tracer_provider(provider)

client = Anthropic()

message = client.messages.create(
    model="claude-opus-5-6",
    max_tokens=1024,
    messages=[{"role": "user", "content": "Hello, Claude"}],
)
print(message.content)
```

Running this prints a single span named `anthropic.messages.create`. If your project doesn't have the OpenTelemetry SDK yet, install it with `pip install opentelemetry-sdk`. No platform connection is involved at this stage.